`aws-external-anthropic:CancelBatchInference` lets a principal call `POST /v1/messages/batches/{id}/cancel` on Claude Platform on AWS. Three sibling IAM actions cover other Message Batches routes: `CreateBatchInference` authorizes `POST /v1/messages/batches`, `ListBatchInferences` authorizes `GET /v1/messages/batches`, and `DeleteBatchInference` authorizes `DELETE /v1/messages/batches/{id}`. Only the list action has a plural name. CloudTrail treats all four as Data events, the type used for high-volume, data-plane operations.